An inflated savings claim is the risk when a Claude-powered app's cost search is summarized from the rounds that chose its winners. Each of three successive picks was scored on the data used to select it, so together they make the overall win look larger than it is. The pitfall is reporting per-round selection scores. The eval-driven search avoids it by headlining the number from Step 5, the final joint confirm of the full configuration.